**Reading each attempt of a Claude Fable 5 fallback turn**

A request sent to `claude-fable-5` can come back answered by `claude-opus-4-8` once server-side fallback, a beta feature of the Claude API and Claude Platform on AWS, has retried a classifier block. The answering model's ID sits in `message.model`. For the attempt-by-attempt record, the response lists one object per try, each with `model`, `input_tokens`, `output_tokens`, `cache_read_input_tokens` and `cache_creation_input_tokens`. A `type` field tells them apart: `"message"` labels the Claude Fable 5 try, and `"fallback_message"` labels the Claude Opus 4.8 try, for example:

```json
{ "type": "fallback_message", "model": "claude-opus-4-8", "input_tokens": 412, "output_tokens": 264,
  "cache_read_input_tokens": 0, "cache_creation_input_tokens": 0 }
```

That list is `usage.iterations`.